Units and conventions, such as whether a distance is in kilometers, can be written into the JSON schema used for Claude structured outputs. In the Claude Java SDK the text lives on the class that the schema is derived from:

```java
import com.fasterxml.jackson.annotation.JsonClassDescription;
import com.fasterxml.jackson.annotation.JsonPropertyDescription;

@JsonClassDescription("One hiking route")
static class Route {
    @JsonPropertyDescription("Total length in whole kilometers")
    public int distance;
}
```

A description of the whole type goes in `@JsonClassDescription`, while `@JsonPropertyDescription` covers one field or getter method. Both are Jackson annotations.